Marisol leads platform engineering at a logistics company whose developers use Claude Code through Amazon Bedrock. In early July 2026, she asks a colleague whether there is something her team could run itself to manage that whole setup from one place, and whether it exists yet or is only planned.

It exists. On June 29, 2026, Anthropic introduced the Claude apps gateway for Amazon Bedrock and Google Cloud and said it was available as of that announcement. Anthropic describes the gateway as a self-hosted control plane for Claude Code, so Marisol's team would run it on its own infrastructure and use it to manage logins, policy, access and cost attribution centrally. To begin, her team downloads the Claude Code CLI binary, deploys the gateway from it, and then configures client machines to connect to it.